Not every Claude Code cloud session begins with a person typing a request in a browser, app, or terminal. Some begin on a schedule, and others begin when a trigger fires. Every such run is itself a cloud session, a Claude Code session hosted on cloud infrastructure. The feature that produces these scheduled and triggered runs is called cloud scheduled tasks.